# Worked example: growing a prompt for an anatomy explorer in Claude

A student wants Claude to build an interactive reference for human anatomy. She begins with only the experience she has in mind:

```text
Build an interactive anatomy explorer with tabbed information panels.
```

That is a valid starting point. Such prompts work best as design briefs covering the subject, the interaction, the data source and the aesthetic standard, but technical constraints can be added as she learns what trips the build up.

Her first addition is the data source, following Claude Academy's example prompt:

```text
Use @ebi-gene-expression-group/anatomogram from npm, with
homo_sapiens.male.svg and homo_sapiens.brain.svg. Don't generate
diagrams yourself. Embed the SVGs directly into the HTML, with no
fetch requests.
```

The package's illustrations are accurate and already contain UBERON ontology IDs, the identifiers used to target each element.

Next come the constraints specific to these files:

```text
After loading, apply default fills and strokes before any other styling.
Remove the visibility:hidden attribute in JavaScript.
Set cleanupIds: false when optimizing.
```

The fills and strokes are needed because every element is styled `fill:none;stroke:none` by default and therefore cannot be seen. The `cleanupIds: false` setting keeps the optimization step from stripping the UBERON IDs.

She finishes with the aesthetic:

```text
Restrained and sophisticated. Warm colors over cold. Serif headings,
sans-serif body, monospace for data.
```

The app now has several components. Before sending, she raises the effort level in Claude's model menu so that Claude can plan the architecture before building. On a model that has a thinking toggle, turning thinking on serves the same purpose.